**A customer unlinked our app on their side and says a request was charged to them afterward. Is that a bug?**

Probably not, because the cutoff isn't instant. In Linked billing under Claude Platform OAuth (beta), new requests that bill the customer typically stop within about 10 seconds of the unlink. That timing holds whoever unlinked, whether it was you or the customer. Requests that were already running aren't cut off: they finish, and the customer is billed for them.

So a request that began before the unlink, or in the few seconds after it, can still land on the customer's bill. The 10 seconds is a typical figure, not an exact boundary.